Your AWS account team and AWS Support are where problems with Claude in Amazon Bedrock are reported. Claude in Amazon Bedrock serves Claude through the Messages API on the `bedrock-mantle` endpoint. A support request about failed calls should include the AWS account ID and the `request-id` from every API response that failed. AWS Support has a second job as well. AWS enforces requests-per-minute (RPM) limits on the Bedrock side, so a request to adjust an RPM limit also goes to AWS Support.